**`get_base64_encoded_image` (Claude Cookbook, Python)**

`get_base64_encoded_image` is the helper function in the Claude Cookbook's vision-with-tools recipe that prepares a local image file for the Claude API. It opens the file in binary mode with `"rb"`, reads the bytes, encodes them with `base64.b64encode`, and calls `.decode("utf-8")` to turn the encoded result into a string. The returned string becomes the `data` value of an image content block.

```python
import base64

def get_base64_encoded_image(image_path):
    with open(image_path, "rb") as image_file:
        binary_data = image_file.read()
        base_64_encoded_data = base64.b64encode(binary_data)
        base64_string = base_64_encoded_data.decode("utf-8")
        return base64_string
```